**I always thought an API key was all the Claude API needed. Now I'm told my TypeScript requests must also say which workspace they belong to. When does that apply?**

That depends on the kind of key. If the Claude API key you give the Anthropic TypeScript SDK is a personal key or a service account key, and it is scoped to the organization, you have to supply the workspace ID yourself. The ID goes in a request header named `anthropic-workspace-id`. Check two things about your key: whether it is a personal or service account key, and whether its scope is the organization. When both are true, set the header. The TypeScript SDK has a per-request option for selecting the workspace.